The label **Not copied to your storage** can appear for the **Safety Case and Transcript storage** setting in Enterprise Frontier Safeguards (EFS, in beta). It tells you that Anthropic isn't copying Safety Cases or Transcripts (readable copies of prompts and responses) to your storage. On Claude Platform, where this setting is optional, having no bucket under it has a consequence: Safety Cases reach your team only if your organization has access to the Safety Cases API.